Model support for the SDK tool runner (beta), which automates Claude's tool-use loop, grouped by family:

- Fable: `claude-fable-5-2`, `claude-fable-5-1`, `claude-fable-5`
- Mythos: `claude-mythos-5-2`, `claude-mythos-5-1`, `claude-mythos-5`, `claude-mythos-preview`
- Opus: `claude-opus-5-6`, `claude-opus-5-5`, `claude-opus-5`, `claude-opus-4-8`, `claude-opus-4-7`, `claude-opus-4-6`, `claude-opus-4-5-20251101`
- Sonnet: `claude-sonnet-5-6`, `claude-sonnet-5-5`, `claude-sonnet-5`, `claude-sonnet-4-6`
- Haiku: `claude-haiku-5-5`, `claude-haiku-4-5-20251001`

The list totals twenty model IDs.